When a model provider answers a call from Claude for Excel, PowerPoint, Word or Outlook, the message it returns has an `id` field. The add-in records that message ID on the call's `agent.stream` span, under the name `request_id`, in the trace it sends to a custom OpenTelemetry collector on Claude Enterprise or a direct-provider deployment. Two cautions apply when matching on it. The value differs in kind from the `request-id` response header, so the two should not be treated as the same field. The attribute is also missing whenever the call fails.